**Why a batched request with the wait tool ends as `errored`**

An `errored` result in place of a 400 error is what a developer sees after batching a Claude Messages API request that includes the wait tool. The outcome is identical when a `tool_result` block in the request carries a `status` field, for example `status: "running"`. These requests have to be sent outside a batch, because both elements belong to async tools, a feature that batch processing does not support.